Turning people down makes Hollis, who owns a picture-framing shop, so uncomfortable that he keeps padding his notes with explanations he half made up. What does the note actually need?

Very little, according to the hiring-screener skill in Anthropic's Small Business plugin. A decline to a job candidate should be kind, prompt and honest, in that order. It carries a clear no, thanks for the time the person spent, and nothing else. It does not need a reason and should not have an invented one. The skill's example shows the length:

```
Hi Sam,

Thanks for applying for the service tech role, and for taking the time.

We're moving forward with other candidates for this one. I appreciate you
putting your name in.

Thanks, Ray
```

Hollis can follow that shape with his own role and name and cut the explanations.